A backend developer at a real-estate portal logs failures from a bulk Claude job. His log prints the word "error" for every failed listing, which tells him nothing about the cause.

He is reading one level too shallow. In the Claude API, an errored Message Batch result (`type: "errored"`) has an `error` field holding an `ErrorResponse`. That wrapper's own `type` is `"error"`. Inside it are a second `error` object, an `ErrorObject` with its own `type` and `message`, and a `request_id` that is either a string or null:

```json
{"custom_id": "listing-88", "result": {"type": "errored", "error": {"type": "error", "error": {"type": "rate_limit_error", "message": "Rate limited"}, "request_id": null}}}
```

The useful category lives at `result.error.error.type`. His logger should also record `result.error.request_id` and allow for a null value there.